**Dialogue: building a per-product chart from `product_surface`**

Two engineers at a Claude Enterprise organization are charting local sessions, those run on users' machines, from the Compliance API list endpoint.

**Mara:** I grouped by `product_surface`. Which values should the legend expect?

**Tom:** `cowork`, `claude_code`, `claude_science`, and `claude_in_chrome`, which is the extension's built-in chat. Microsoft 365 gives `office_agents/excel`, `office_agents/powerpoint`, `office_agents/word`, and `office_agents/outlook`. The Google add-ins give `office_agents/google_docs`, `office_agents/google_sheets`, and `office_agents/google_slides`. There is also `null` when the product was not recorded.

**Mara:** I have plain `office_agents` rows too. Can I fold them into Microsoft 365?

**Tom:** No. That value covers Claude for Microsoft 365 and the Google add-ins alike when the app was not recorded, and nothing else in the response separates them. Give it its own bar.

**Mara:** One of those rows turned into `office_agents/google_sheets` overnight.

**Tom:** The value follows the session's most recent activity. The API started recording the Google values on October 5, 2026, so a Google session last active on or before then can show `office_agents`. It switches when the user works in it again.

**Mara:** The Claude Science bar looks tall.

**Tom:** That is expected. The app's background work, like naming a conversation, can be listed as separate sessions. On newer app versions that includes the reviewer and delegation tracks, and on older ones some of it lands as extra messages in the main transcript. A conversation that spans some app updates also counts twice.

**Mara:** And a value we have never seen?

**Tom:** Pass it through as its own label, and ignore fields we don't expect, so the chart keeps working when new product surfaces ship.